**`sandbox_egress_restricted`**

`sandbox_egress_restricted` is an error code that the Claude API's beta Update Federation Issuer endpoint (`POST /v1/organizations/federation_issuers/{federation_issuer_id}`) can return when a caller tries to edit a federation issuer, a registered external OIDC identity provider. It comes with HTTP status 403 and appears in the response body as the value of `error.details.error_code`. The endpoint can also return the general HTTP errors that any Claude API method can produce.